# Worked example: a Rust developer on Claude's Pro plan tries three betas

Priya is a hypothetical freelance developer on the Pro plan. She writes Rust, works in Claude Code, and keeps separate Google calendars for two clients. Three Claude features, all in beta, apply to her work.

**Step 1: scheduling a kickoff call.** Priya has one Google Calendar account connected to Claude and needs the other. She opens Google Calendar in Customize and chooses Add another account. The same route works for Gmail and Google Drive. With both calendars connected, she asks Claude in a single chat to find a time that works across them. Pro qualifies, since multiple accounts are in beta on Free, Pro, and Max plans.

**Step 2: talking through the project.** Before writing code, she discusses the design aloud. Claude Code supports voice conversations with Claude on web and desktop, in beta on Pro, Max, Ultra, and Team plans, so her plan is covered here too.

**Step 3: building the integration.** Her client's service has to call the Claude API from Rust. She picks the Rust SDK for the Claude API, which is available in public beta and lets her build with Claude using typed requests and responses.

**Changing the plan changes the result.** On Free, Priya would be within the listed plans for the second calendar in step 1, but Free is not among the plans listed for voice in step 2. On Team the reverse holds: voice in Claude Code lists Team, and the multiple-accounts beta does not.